**How Claude comments on a pull request from the cloud without holding your token**

Asking Claude to read an issue, list pull requests, fetch a diff, or post a comment works in a Claude Code cloud session with nothing to install or configure for those actions. Your GitHub token stays outside the container, because authentication goes through the GitHub proxy, which relies on the GitHub authentication option you set up. The feature behind this is the set of built-in GitHub tools that cloud sessions include.